Reporting that Claude helped with a document is a disclosure. It becomes a commitment once the author also affirms that they stand behind the final output. This accountability piece is one of five elements in an AI diligence statement, the note that explains AI's role in a person's work, and it goes by the label "who is responsible."